For a Claude Desktop SSH remote session to finish setup, the SSH user needs the ability to run programs from `~/.claude/remote` on the remote host, and ensuring this is up to the host's administrator. A `noexec` mount on the home directory, security software, or a restricted login shell can each stand in the way. The user sees `Ask <host>'s administrator to let Claude's server run`. Security software goes with the code `[SERVER_NOT_RUNNABLE]`, a restricted login shell goes with `[SETUP_DIR_NOEXEC]`, and the `noexec` mount is a cause listed for both.